Claude Enterprise administrative APIs extend beyond members, invites and organization info:

* **Usage and Cost Analytics API:** in beta, takes a key with the `read:analytics` scope.
* **IP allowlist endpoints:** in beta, also available to Claude Console organizations.
* **Enterprise-only:** groups, custom-role reads, Claude Academy enrollments, the Spend Limits API and the Plugins API.
* **Enterprise-only and in beta:** the Claude Tag API, the project tag endpoints and the Claude Code Managed Settings API.

A Claude Enterprise (claude.ai) organization can call every item on this list.